An assistant corporate secretary wants a board approval drafted without a meeting, and she wonders how Claude will know her company's home state, its directors and its preferred wording.

The `/written-consent` skill, part of the corporate-legal plugin in Anthropic's claude-for-legal repository, drafts unanimous written consents, which are board or committee approvals adopted in lieu of a meeting. It begins by telling Claude to load the `## Board & Secretary` part of the practice profile:

```
~/.claude/plugins/config/claude-for-legal/corporate-legal/CLAUDE.md
```

Five items come from there. They are the location of the consents repository, the house resolution language, the state of incorporation, the board composition, and the scope and any limits of written consents. The state of incorporation is used for notice requirements. The board composition supplies the list of signatories.